A post-tool-use summary instruction is a prompt line that asks Claude to recap its work once a task involving tool calls is finished. It is useful with Claude's latest models, which might omit a verbal summary after calling a tool and move straight to the next action. The instruction can be a single sentence:

```text
After completing a task that involves tool use, provide a quick summary of the work you've done.
```

Add it when you want more visibility into what Claude did.